The `decision` object in `waypoints/decision.json`, the final decision record of Anthropic's Prior Authorization Review Skill, has six fields. `outcome` is APPROVED, DENIED or PENDING. `auth_number` follows the format PA-YYYYMMDD-XXXXX, and `valid_from` and `valid_through` are YYYY-MM-DD dates. The authorization number, both dates and `limitations` can be null, while `override_applied` is true or false. The skill's schema shows it as follows:

```json
  "decision": {
    "outcome": "APPROVED/DENIED/PENDING",
    "auth_number": "PA-YYYYMMDD-XXXXX" or null,
    "valid_from": "YYYY-MM-DD" or null,
    "valid_through": "YYYY-MM-DD" or null,
    "limitations": [...] or null,
    "override_applied": true/false
  },
```